**Q: I already have video subscription working in the Zoom Video SDK on Windows. Each user has one share the same way they have one video stream, so I can reuse that logic, right?**

No. The Windows Video SDK guide in the Zoom plugin, a partner-built Claude plugin in Anthropic's knowledge-work-plugins repository, describes screen share subscription as fundamentally different from video subscription. A user has one video stream, but can have several active share actions at the same time, which the guide calls multi-share. Its example is a user sharing a screen and a whiteboard simultaneously.

Since one user can have more than one share, the key object for sharing is `IZoomVideoSDKShareAction`. The SDK passes it to the `onUserShareStatusChanged` callback, and each such object represents one specific share stream.